**A three-column comparison for choosing a level**

Picture a small table with one row per candidate setting and three columns: quality, tokens, and cost per task. Filling it in with an application's own workload is the recommended way to pick an effort level (`output_config.effort`, the control for amount of thinking) for Claude Opus 5.6. Give `low` a row too. Results gathered on Claude Opus 5.5 can't stand in for this test, because identical level names don't translate into identical thinking across the two models.